Isolated contexts and parallel execution are useful when complex work is too tangled for one agent to handle well alone. Giving each agent a context of its own while they work side by side helps raise output quality and may get the job finished sooner. Claude Managed Agents provides this within one session, with one agent coordinating the rest, through a beta feature named multiagent orchestration.